A consultant's client runs everything on Google Cloud and asks whether the computer-use-best-practices demo in anthropics/claude-quickstarts can reach Claude that way. It can. The field `cfg.provider` selects the API surface from three values: `"anthropic"`, the first-party default; `"vertex"`, which uses Google Cloud via `AnthropicVertex`; and `"bedrock"`, which uses AWS via `AnthropicBedrock`.

An extra install is required, because Vertex and Bedrock need optional SDK dependencies that `requirements.txt` does not include. The consultant runs the command that matches the provider:

```bash
pip install "anthropic[vertex]"
# or, for AWS
pip install "anthropic[bedrock]"
```

The credentials each provider expects are listed in `.env.example`. He should also check the advisor tool and server-side autocompaction settings, since both are first-party-only beta features and enabling either with another provider raises a `ValueError` at startup.